When Ads Manager, analytics and CRM report different totals, the gap needs an explanation. For ChatGPT Ads, one Claude skill provides it using matched definitions and uncertainty. Automations.app lists that skill as attribution-reconciliation within its plugin OpenAI Ads Optimizer, which is independent and not affiliated with OpenAI.